**Q: What exactly gets cut off when I use "sign out" on a user through the Claude Enterprise Admin API? I need a list for our runbook.**

The beta request `POST /v1/organizations/users/{user_id}/sign_out` ends three things:

1. **Sign-in sessions.** Every session on the person's Claude account ends, across all browsers and devices.
2. **Trusted devices.** These are the browsers, computers and phones the person registered as trusted for sensitive actions. Each one has to be registered again.
3. **OAuth tokens issued for your organization.**

Note one limit in the runbook too: anything already stored on a device stays there, because the request deletes none of it. With the Python SDK, which sends the beta header for you:

```python
client = anthropic.Anthropic()

user = client.beta.organization.users.sign_out("user_01AbCdEfGhIjKlMnOpQrSt")
```